To compare strategic acquirers side by side in a sell-side process, each one gets a row recording its name under Buyer, then Sector, Revenue, Strategic Fit (High/Med/Low), Financial Capacity, M&A Track Record (Active/Moderate/None), Likelihood and Priority (A/B/C). The eight-column layout puts fit, financial capacity and deal history next to a final priority letter. It is the strategic buyer table used by the buyer-list skill in Anthropic's Investment Banking plugin, published in the anthropics/financial-services repository.